**Troubleshooting: Claude Opus 4.8 rarely calls the tools it has been given**

**What you see.** A market-analysis agent built on the Claude API has web search tools available. The logs show Claude Opus 4.8 working through questions on its own and seldom searching.

**Why it happens.** Claude Opus 4.8 leans toward reasoning rather than calling tools. In most cases that preference gives better results, so first confirm that your task really needs more tool use.

**Step 1: check the effort level.** Effort is the parameter that trades capability for speed and cost, and raising it makes Claude Opus 4.8 use tools more, particularly in knowledge work. In agentic search and in coding, `high` and `xhigh` show substantially more tool activity. For an agent, go to `xhigh`, which is the recommended starting level and the best one for most agentic and coding work. `high` balances token use with intelligence and is the minimum for most intelligence-sensitive work.

**Step 2: give the run enough room.** After moving to `xhigh` (or `max`), set a large max output token budget, because Claude Opus 4.8 needs space to think and act across tool calls and subagents. Begin with 64k tokens and adjust.

**Step 3: explain the tools in the prompt.** State when each tool should be used and how to use it properly. For neglected web search tools, spell out both the reason and the method. The analysis agent might be told:

```text
Competitor prices change often, so figures from memory may be out of date.
Before quoting a price, run a web search for the product name and use the result.
```